# Timeline: what happens when in a self-hosted Claude Managed Agents session

A session on a self-hosted Claude Managed Agents server has a few moments at which timing changes what a client sees. The calls below are from the Python SDK.

**At creation.** `client.beta.sessions.create` takes `agent`, `environment_id` and, to include a first message, `initial_events` holding a `user.message` event whose `content` is a list of blocks like `{"type": "text", "text": "..."}`. The response carries an ID beginning with `sesn_`. No second request is needed to get things moving, since the agent starts right away.

**When the agent calls a built-in tool.** A call to `bash` or another built-in tool goes to a worker that serves the session's environment. Normally the session carries on without pausing.

**About 3 minutes after an unclaimed call.** If no worker has taken the call, the session pauses with the stop reason `requires_action`. The client has no answer to give here. It keeps the stream open, and the turn picks up again once a worker runs the call and returns the result.

**After 10 minutes with no events.** The server can close the event stream, and it can do so while the agent is still working. A plain `for event in stream` loop ends without reconnecting.

**Once the session is idle.** This is the time to send the next message. Check the status in the server's console or with `ant beta:sessions connect`. Sending earlier risks having the previous turn's end stop a loop that quits when a turn ends.

**Just before sending.** Open `client.beta.sessions.events.stream(session_id)` first and call `client.beta.sessions.events.send(session_id, events=[...])` second. Events produced before the stream opens aren't delivered on it.